Part 1 of the corporate-legal cold-start interview, from Anthropic's anthropics/claude-for-legal repository, falls back to structured questions when the user uploads no authority document such as a delegation-of-authority policy. It asks for the company name to use in outputs, the industry, and whether the company is private, public or a subsidiary of a public company. It also asks for the primary jurisdiction of incorporation, the legal team's size and the escalation contact. The answers are written to `## Company profile` in the plugin config.